**Default spend cap in Linked billing**

The default spend cap is a customer's fallback monthly limit in Linked billing, the Claude Platform beta feature that bills apps' Claude API usage to the customer's organization. It applies in full to each linked app that lacks its own cap. An Admin or Billing member sets it on the Linked platforms page under **Default spend cap**, with **Set default** or **Edit**. To remove an app's own cap, the member clicks the app, **Edit spend cap**, then **Remove cap**. The app then uses the default cap or has no cap.